One API call from a newsroom's fact-checking tool shows several summarizing steps in its usage data. The developer expected one at most and suspects a retry bug.

It is expected behavior. The tool combines web search, a server tool, with threshold compaction on the Claude Messages API (beta, header `compact-2026-01-12`), which summarizes context when input tokens reach a trigger. With server tools, the API tests that trigger at the beginning of every sampling iteration. A single request can therefore compact more than once. How often depends on the threshold and on how much output is generated.

The threshold is set in the edit and defaults to 150,000 input tokens:

```json
{ "type": "compact_20260112", "trigger": { "type": "input_tokens", "value": 100000 } }
```

Each compaction is a billed sampling step, so total the entries in `usage.iterations` for cost.